Neither the Files API nor the Skills API on Claude Platform requires a beta header, because both have left beta. A single exception concerns Claude Managed Agents, which is still in beta: filtering `files.list` by `scope_id` to list a session's files requires `managed-agents-2026-04-01`. Requests that keep sending the earlier headers `files-api-2025-04-14` or `skills-2025-10-02` still work, but they get the old beta response shapes.